**`CLAUDE_STREAM_IDLE_TIMEOUT_MS` and 400 recovery in Claude Code 2.1.347**

`CLAUDE_STREAM_IDLE_TIMEOUT_MS` is the value to raise when Claude Code should wait longer for a first response. In version 2.1.347, that wait on custom base URLs, gateways, Bedrock, Vertex and Foundry was changed to end at 5 minutes instead of 5 to 6. The release also changed recovery from unexplained 400 errors behind gateways and on Bedrock, Vertex and Foundry: Claude Code retries once, then turns off optional API features until `/clear`.